**Q: I finished Claude Code 101. That's the only Claude Code course on Claude Academy, right?**

No, a second course also has Claude Code in its title. "Claude Code in action" has 9 lessons and is listed at 1 hr. You may have missed it because the two appear in different groups of the Claude Academy catalog: "Claude Code 101" (12 lessons, 1.5 hr) is under "Start your journey", while "Claude Code in action" is under "Learn the products". Both courses come with 1 quiz and a completion badge, so finishing the second one can earn you another badge. It is also the shorter of the two, by three lessons and half an hour.